**Aligned but uncoupled: multi round-trip requests and MCP tasks**

Two MCP proposals point in a similar direction without being tied together. One is Multi Round-Trip Requests, numbered SEP-2322. The other permits a server to return a pollable task handle at its own discretion, in addition to immediate results, a design known as unsolicited tasks. The alignment between them is described as incidental, and no coupling exists. That statement comes from the second proposal, SEP-2663 (Tasks Extension, created 2026-04-27), whose Final text records the accepted design and leaves later changes to the current specification.